**Worked Example: Building a Shortlist with the CarGurus Plugin for Claude**

This example follows an imagined shopper who has added CarGurus, a car-shopping plugin from the Claude marketplace, and wants a vehicle for the daily trip to work.

**Starting from a need.** The shopper has no make or model in mind, so the first request is for "reliable commuter vehicles." That phrase is one of three broader needs that the CarGurus listing gives as examples. A parent might have asked for "great family cars," and someone worried about winter driving might have asked for "cars that are safe in the snow."

**Switching to specific criteria.** After some thought, the shopper settles on a budget and decides that a heavily driven car is unacceptable. The plugin also searches by specific criteria, so the next request can be stated in terms of price and mileage. Make and model are available as criteria as well, should the shopper come to favor a particular vehicle.

**Examining the matches.** The listings that match can be explored in detail. CarGurus offers high-quality photos, full vehicle specifications, safety information and dealer details. The shopper looks at the photos, reads the specifications and the safety information, and notes the dealer details for the cars that seem promising.

**Comparing and narrowing.** The shopper weighs the candidates against each other and keeps the strongest few. The marketplace listing names both of these activities, comparing options and narrowing down to a shortlist, and claims that in either case the app helps users "translate real-world needs into confident car-buying decisions." In this example, the real-world need was the commute.